**Is it true that Boris Cherny predicted the end of the IDE and a Spotify exec thought he was crazy?**

That matches how Niklas Gustavsson, Spotify's Chief Architect and VP of Engineering, told it in their Office Hours interview. He recalled that around the September before the interview, Cherny said something like, "I don't think at the end of the year anyone is going to be using an IDE," meaning an integrated development environment. Gustavsson didn't say so aloud, but he thought the prediction was crazy and could imagine it on maybe a two-year timeframe. Two months later he found himself no longer using an IDE. He described the change in how he worked as one he had not seen in 30 years of doing this work.